**What computational evidence does Binder Gauntlet gather that a designed backbone is stable and designable?**

The developability reference of Anthropic's Binder Gauntlet skill uses proxies. It takes pLDDT from re-predicting the monomer, and RMSD to the design. It scores the designed sequence on the designed backbone with the inverse-folding models ProteinMPNN/SolubleMPNN for log-likelihood, adding an ESM-family language model pseudo-log-likelihood if available. The backbone is also redesigned N times, and the median sequence identity to the design is reported with the number of redesigns that refold to the backbone. High recovery and many refolding alternatives indicate a designable, robust backbone. Sanity checks look for helix capping residues, no buried unsatisfied polar side chains in the core, and no large internal cavities.